A session that goes idle with the type `refusal` in the idle event's `stop_reason` or `stop_details` has had its turn declined by a safety classifier. On the Claude API this is listed for nine models: Claude Haiku 5.5, Claude Sonnet 5.5 and 5.6, Claude Opus 5, 5.5 and 5.6, and Claude Fable 5, 5.1 and 5.2. No Claude Mythos model is included, although the Messages API lists three. This is the Managed Agents form of classifier refusals, which is in beta.